Suppose a repository's `.mcp.json` declares an MCP server called `filesystem`, and you want Claude Code to leave it out of your sessions with no approval prompt. Put the server's name, matching its spelling in `.mcp.json`, in an array in any settings file the session loads: `~/.claude/settings.json`, `.claude/settings.json`, `.claude/settings.local.json` or managed settings. The key that holds this array of strings is `disabledMcpjsonServers`, which has no value until someone sets one.

```json
{
  "disabledMcpjsonServers": ["filesystem"]
}
```